A high school band director juggles a spring tour, instrument repairs, and a fundraiser. His habit with assistants is to paste a summary at the top of every new conversation, because otherwise he must explain the background again. Mixing all three topics in one stream gets messy.

Claude Duet offers two ways to organize this. The main thread stays in one place, so Claude Duet picks up where you left off. For different topics you can start separate channels, and those channels share the same memory. He could open one channel for the tour and another for the fundraiser, and both would draw on that shared memory.

Claude Duet is a research preview of Claude that you message by text or voice. It requires an invitation and a Pro, Max, or Ultra plan in the US, India, Indonesia, Brazil, or Japan.